After `docker compose up -d` returns without errors, a developer at a seed supplier still can't tell whether the greenhouse-sensor server is reachable from claude.ai or whether the token pasted earlier was accepted.

For an MCP tunnel in Claude Enterprise on Docker Compose, the tunnel client's log answers the token question:

```bash
docker compose logs tunnel-client | grep -E "relay authenticated|at capacity"
```

A `relay authenticated` line shows that Anthropic accepted the connect token, the secret stored in `data/connect-token`. These lines should list your route names, the names under `servers` in `config/tunnel-client.yaml`. No `at capacity` line should appear. If the output differs, work through the checks for an MCP tunnel.

A clean result doesn't cover everything. Only an actual tool call through the tunnel, made after the server is added as a connector, proves that the domain and the certificate are correct.